**Five misconceptions about Anthropic SDK middleware, corrected**

*"Interceptors are a separate feature from middleware."* The two words name one hook in the Anthropic SDK, and its job is to intercept and modify the SDK's requests and responses. Your code gets control at two moments: before the HTTP client sends a request, and after the HTTP client receives the response.

*"Middleware can only watch."* A middleware may inspect traffic, and it may also change it. On the way out it can substitute a different request. On the way back it can return a replacement in place of the response that came from the next handler (the next step in the chain).

*"One API call means one pass through the middleware."* The chain sits between the SDK and the HTTP client, inside the SDK's retry loop. Every attempt to send the request goes through all of the middleware, and that includes each automatic retry. A call that needs three attempts leaves three entries in a logging middleware's output and three measurements in a timing middleware's output.

*"A Python middleware works with either client class."* `AsyncAnthropic` accepts only async middleware. A function written for the synchronous `Anthropic` client needs these edits first: declare it with `async def`, write `await call_next(request)` for the forwarding call, and swap `CallNext` and `APIResponse` for `AsyncCallNext` and `AsyncAPIResponse`.

*"The hook is limited to the Claude API."* Middleware has stable status on seven platforms:

- Claude API
- Claude Platform on AWS
- Amazon Bedrock
- Amazon Bedrock (bedrock-runtime)
- Microsoft Foundry
- Claude Models on Google Cloud (Anthropic managed)
- Claude Models on Google Cloud (Google managed)